A kindergarten teacher has a class roster two days before term starts and wants every child's name in big, rounded, friendly letters. She has no design software and no wish to draw two dozen names by hand.

Bubble Letter Generator, a plugin listed in the Claude marketplace, fits this job. It turns text into bubble letters, and it accepts four kinds of input: a single name, a list of names, a few words, or the alphabet. Her roster counts as a list of names. A short greeting for the classroom door would count as a few words, and a set of letters for reading practice would be the alphabet.

To get the plugin, she opens its marketplace page at claude.com/marketplace/plugins/bubble-letter-generator and selects "Add to Claude", a link that opens in a new tab.